**The request to create my `wag` credential went through without an error. Can I move on?**

Read the response body first. On self-hosted Claude Managed Agents, the last step in giving an agent access through workload authorization grants (beta) is comparing the response with what you submitted. Look for the scope you sent, and the tenant if you sent one.

When either value is absent from the response or comes back as `null`, delete that credential and add it again. One known cause is the `ant` CLI: some releases drop `scope` from standard input with no error, so when you recreate the credential there, supply `auth` through the `--auth` flag.